**Failure handling in the MCP Skills extension**

The failure rule of the Model Context Protocol (MCP) Skills extension covers three cases: the lookup fails, approval is denied, or verification fails. In each, the host does not load or use the content. A changed manifest, the list of a skill's file URIs, digests, and sizes, has a defined recovery path. The host refreshes the skill entry and obtains any required approval again.